**First turn of a cloud conversation and stdio MCP servers**

The opening turn of a new conversation in a Claude Code cloud session used to wait for certain stdio MCP (Model Context Protocol) servers that it stopped waiting for in version 2.1.288, dated October 2, 2026. Which servers were skipped depended on their configuration. The wait was removed for a stdio server whose config sets `alwaysLoad: false`.